# Prompt arguments in the Model Context Protocol

In the Model Context Protocol (MCP), a prompt is a prompt or prompt template that a server offers, and its `arguments` list names the values used for templating it. Version 2026-07-28 of the schema describes each entry in that list with the `PromptArgument` type:

```ts
interface PromptArgument {
  name: string;
  title?: string;
  description?: string;
  required?: boolean;
}
```

Only `name` is mandatory. A server can leave out the other three fields.

Two of the fields identify the argument, and they serve different readers. The `name` is intended for programmatic or logical use. Past versions of the specification also used it as a display name, and it still fills that role as a fallback when no `title` is present. The `title` is intended for user interfaces and end users. It should be easy to read and understand, even for someone who does not know the terminology of the domain.

The display rule follows from that split: show `title` when it exists, and show `name` otherwise. The schema records one exception, which concerns the `Tool` type and not prompt arguments. For a `Tool` with no `title`, `annotations.title` should be preferred over `name` if it is present.

The remaining two fields say more about the argument. The `description` explains it in human-readable text. The boolean `required` states whether the argument must be provided. A `code_review` prompt, for example, can declare this argument:

```json
{
  "name": "code",
  "description": "The code to review",
  "required": true
}
```

This argument has no `title`, so a client should label it `code`.